# Design note: what depends on a Claude Code plugin's name

A Claude Code plugin has two name-like fields in `plugin.json`. `displayName` is the label users see, and an author changes it when a different label is wanted. `name` is the identifier, and several things depend on it.

**How the plugin is addressed.** Users of an author's own marketplace, a JSON catalog of plugins, install by `name@marketplace`, for example `deploy-helper@your-marketplace`. A plugin listed in Anthropic's directory arrives differently. A person installs it on claude.ai, it is then on their account, and Claude Code loads it as `<name>@synced`, such as `deploy-helper@synced`.

**How installs are remembered.** Claude Code records an install under the name in use at the time. Renaming a published plugin therefore costs existing users the plugin, which is why the rule is never to do it.

**How older releases are found.** Claude Code v2.1.323 or later can install an earlier tagged release for a user whose version is outside the newest release's `engines` range, the Claude Code versions it supports. It searches for tags by the marketplace entry's name, so the entry and `plugin.json` must use the same one.

**When a rename can't be avoided.** The marketplace file accepts a `renames` map, which migrates existing installs to the new name. Without it, those installs fail with this error:

```text
Plugin "<name>" not found in marketplace
```